# Comparison: four ways to keep users informed during a Claude Sonnet 5.5 turn

A long tool-calling turn on the Claude API can reach the user through four mechanisms. Each one solves a different problem, and they can be combined.

| Need | Mechanism | Where it is configured |
|---|---|---|
| Summaries of the model's running notes | Progress-update `thinking` blocks | Request and client |
| Verbatim content mid-turn | A tool for messaging the user | `tools` list |
| Updates at predictable moments | System prompt instruction | Prompt |
| A nudge when the turn goes quiet | One-turn reminder | Harness |

**Summaries.** With adaptive thinking, set `display` (Ruby `display_`, C# and Go `Display`) to `"updates"`, pass `thinking-display-updates-2026-08-18` in the `anthropic-beta` header, and show each `thinking` block that has text.

**Verbatim content.** A code snippet, or a question that needs an answer, has to reach the user word for word. Provide a tool for sending the user a message, and restrict it by instruction to that kind of content. It belongs in the first request of the session, which keeps the `tools` list stable afterward.

**Predictable moments.** Claude Sonnet 5.5 follows a system prompt request such as one line of intent before the first tool call and a short recap at the end. First delete anything like "hold all findings for the final response." Human-in-the-loop work gains the most.

**Nudges.** The harness, meaning the code that runs the tool loop, counts consecutive tool-calling steps with no text or progress update. After several, five for instance, it appends a turn-scoped system message (beta) after the latest tool results:

```text
The user hasn't heard from you in a while: say in a few words what you're doing, then continue.
```

Two or three reminders are the limit for a turn that stays quiet, since the model can regard frequent harness text after tool results as possible prompt injection.